A web app that lets a user join a Zoom meeting, tracks who is in it, and shows live state such as the active speaker or video on/off matches one approach in the partner-built Zoom plugin from anthropics/knowledge-work-plugins. The same holds for a custom meeting UI that updates in real time. For these needs, the plugin's guide "Retrieve Meeting Details and Subscribe to Events" points to the combination of the REST API and Meeting SDK events, which it calls Pattern 3.